During a repository cleanup at a tabletop-game publisher, an intern finds two files committed by mistake. Both belong to Claude's link to the private playtest-results server: a connection token and a TLS private key.

That pair is the dangerous combination for MCP tunnels on Claude Platform (research preview), which connect a workspace to private Model Context Protocol (MCP) servers. An attacker who obtains the tunnel token and one of your TLS private keys could impersonate your proxy, the component in your network that terminates the inner TLS layer, and read MCP request payloads.

Under the shared responsibility model, securing tunnel tokens and TLS private keys falls to your organization, and each should be treated as a high-value secret. If the publisher suspects a breach, notifying Anthropic is also its responsibility.